Editing a conversation partway through can cost Claude its earlier reasoning. If an application changes the system prompt, the tools, or an earlier message, the thinking blocks that come later in the history can become invalid. Whether Claude can use the blocks returned from previous turns of a Messages API conversation is settled by checks, and Claude Platform calls those checks preserved thinking.